Tomasz is a backend developer at a software vendor adding live screen assistance to its help center. The front-end team is waiting on him, and he wants to know what to build first.

The Zoom plugin's customer support co-browsing guide (anthropics/knowledge-work-plugins on GitHub, `partner-built/zoom-plugin`) makes an authentication server its first implementation step for the Zoom Cobrowse SDK. It is an Express endpoint, `POST /cobrowse-token`, that reads `role`, `userId`, `userName` and `caseId` from the request body, signs a JWT, records the session and returns the token as JSON. In outline:

```javascript
app.post('/cobrowse-token', (req, res) => {
  const { role, userId, userName, caseId } = req.body;
  // build the payload and sign it into `token`
  logCobrowseSession(caseId, userId, role);
  res.json({ token });
});
```

The `logCobrowseSession(caseId, userId, role)` call logs each session for tracking against its case. The response body has the shape `{ token }`.